**Self-check quiz: thinking, context and configuration on the Claude API**

Thinking is Claude's reasoning ahead of its answer. Decide whether each statement is true before reading the response.

**1. "Every Claude model holds on to the same thinking blocks from past turns."**
False. Which earlier blocks are kept is decided by the model handling the conversation, and the outcome is not uniform across Claude models.

**2. "Reasoning that the user never sees takes no room in the context window."**
False. Thinking counts against the context window. Output tokens likewise count the full thinking, while the response shows only a summary or nothing. The field `usage.output_tokens_details.thinking_tokens` reports the share spent on thinking.

**3. "Prompt caching needs attention when a request uses thinking."**
True. Some things invalidate the prompt cache in such requests. A cache breakpoint also cannot sit on a thinking block: `cache_control` belongs on a later block, and the preceding thinking is cached along with it.

**4. "Leaving `display` unset gives the same output on all models."**
False. `display`, inside the `thinking` field, has a default that varies by model. On many it is `"omitted"`, giving a signature with no text, and `"summarized"` asks for a summary.

**5. "Configuring thinking is only a matter of display."**
False. A set of limits applies to requests that use thinking, and those belong to configuration as well. Invalid combinations fail with a 400 error: adaptive thinking, for one, accepts no `budget_tokens` and is steered with effort.

**6. "Anthropic has an example of reasoning that lasts beyond one turn."**
True. "Build an agent that thinks across tool calls" constructs a small inventory agent. Claude reasons in the gaps between tool calls, and that reasoning is retained from each turn to the following one.